**Q: One long test conversation improved dramatically after my preserved-thinking change. Good enough to merge?**

One conversation cannot settle it in either direction. In a Claude API preserved-thinking migration, for models such as Claude Fable 5.1, you are removing history edits that invalidate later `thinking` blocks, and each keep-or-revert decision rests on the slice: the whole set of test conversations you replay.

A big improvement in a single conversation does not justify keeping a fix, and a single bad swing does not justify reverting one. Once the pair diff of the first breaking requests is clean, replay the same slice. Compare the share of conversations with a break, and the first-break turn, against the last kept state.